**`BetaScreenshotResult`**

`BetaScreenshotResult` is the return type of the `screenshot` method in a Python driver for Claude's beta computer toolset. Fill `data` with a base64-encoded PNG and set `media_type` to `"image/png"`. The image defines the coordinate system, because the coordinates Claude sends are pixel positions within it. Its counterpart for the `cursor_position` method is `BetaComputerCursorPositionResult`, built from `x` and `y`. Below, `self.display` is your own desktop wrapper.

```python
def screenshot(
    self, context: BetaToolsetCallContext, input: BetaComputerScreenshotInput
) -> BetaScreenshotResult:
    data = self.display.png_base64()
    return BetaScreenshotResult(data=data, media_type="image/png")
```